An esports tournament site is about to launch a new login system, and its lone developer wants an agent to look over the code. The session exists, but it has not yet been told what to do, and the only tool at hand is a terminal.

A task reaches a Claude Managed Agents session as a `user.message` event, posted to the session's events endpoint:

```bash
HEADERS=(
  -H "Content-Type: application/json"
  -H "x-api-key: $ANTHROPIC_API_KEY"
  -H "anthropic-version: 2026-10-21"
  -H "anthropic-beta: managed-agents-2026-04-01"
)

curl -X POST https://api.anthropic.com/v1/sessions/$SESSION_ID/events \
  "${HEADERS[@]}" \
  -d '{"events": [{"type": "user.message",
    "content": [{"type": "text", "text": "Review the auth module for security issues"}]}]}'
```

`HEADERS` is a bash array of the common headers, including the API version `2026-10-21` and the beta header `managed-agents-2026-04-01`. `$SESSION_ID` holds the session's ID, such as `sesn_abc123`. The instruction is a text block within `content`, and the event sits within a top-level `events` array.